**Claude Code mod**

A mod is a kind of Claude Code plugin. What sets it apart is an entry file named the hooks module, written in JavaScript or TypeScript, which holds functions that Claude Code calls as events occur. There are two routes to making one. You can describe what you want in a Claude Code session and let Claude write it, or you can write the code yourself, which teaches you how a mod's code works. Use Claude Code v2.1.287 or later for either route.